A learning and development lead at a grocery retailer has budget for one AI course and plans to enroll everyone in it, from the finance chief to the people stocking shelves. A colleague wonders whether one course will serve such different jobs.

Anthropic's Enterprise AI Transformation Guide for Retail points away from a single course. It says that scaling AI success requires developing deep AI capability across every role in a retail organization, and that "different audiences need different learning journeys." The guide names four audiences: executive leadership, middle management, frontline teams, and power users and champions. Following it, the lead would keep the goal of reaching every role but design four tracks, one for each group, instead of giving everyone the same material.